# Handoff notes: owning the plugin release pipeline

You now own the job that uploads our plugin to a Claude Enterprise organization through the Plugins API. These behaviors are not visible in the job's code.

**Our manifest has two contributors.** The repository root holds a `SKILL.md` whose frontmatter declares `commands`. Because it declares a plugin component under a manifest key (`mcpServers` would count too), the server merges it with `.claude-plugin/plugin.json` at upload time:

| Frontmatter field | Outcome |
| --- | --- |
| Component keys such as `commands` | Merged into the manifest |
| `hooks` | Not merged; they stay with the skill |
| `name` | Becomes `displayName`, first 64 characters only |
| `description` | Merged, first 500 characters only |
| `version`, `license` | Merged |

`plugin.json` takes precedence for any value that both files set. If someone bumps `version` in the frontmatter and the manifest shows no change, check whether `plugin.json` already sets it. If the display name looks chopped, measure the frontmatter's `name`.

**The upload step has no automatic retry on server failures, on purpose.** After a `500`, a `503`, or a dropped connection, the new plugin or version might have been stored anyway. The job halts so that nothing is resent blindly. Version history is available at `GET /v1/organizations/plugins/{plugin_id}/versions`.

**The teardown step accepts `404` on a repeat.** It deletes trial plugins and removes installation settings (the settings for who can use a plugin). When a first attempt succeeded but its response never arrived, the second attempt returns `404`, and the job counts that as done. This holds only when the IDs in the request are correct.